A developer at a logistics company shows three of his own web pages inside Claude: a route map, a driver roster and a billing screen. He has sketched layouts for every mix, such as the map allowed while billing stays blocked, and wonders how many combinations to test.

His pages are embedded sites in an MCP App, declared as origins in `frameDomains`, and his server is a custom connector, added to Claude by URL. For a custom connector, Claude treats the origins as all or none. The view, meaning one rendered instance of the app's UI, receives every origin declared in an accepted form, or none of them. He needs two states: all sites available, or a fallback.

An entry written in an unaccepted form counts as undeclared. Embedded sites for custom connectors are available to a limited set of organizations, and not in every conversation.